**Should my connector look people up by email or by `sub` once they return from Claude's approval page?**

By `sub` first, then by email address, and only after verifying the response. In sign-up with Claude from a connector (beta), your authorization server finds Claude's saved request by your `state`, checks the callback's `iss`, exchanges the code, and validates the ID token. Then it searches for an account using `sub`, the identifier that your OAuth app gets for the person, and falls back to the email address. An email match doesn't always settle it: the person can be required to log in to that account first. If your server resets the session at login, move Claude's saved request into the new session so you can still complete it.